Whenever Diego updates the Kubernetes Deployment of his team's self-hosted Agent Proxy for Claude Code, he sleeps for a minute and hopes the new pods are up before testing. He wants a signal he can rely on, since old pods can serve requests with their old settings until the rollout finishes.

From a shell with access to the cluster, he waits for the rollout with this command:

```bash
kubectl --context '<context>' -n agent-proxy rollout status deployment/agent-proxy
```

He substitutes his own cluster context, namespace, and Deployment name; `agent-proxy` is the example value for both the namespace and the Deployment. The success message is his cue for the next step: listing the pods with `kubectl get pods` in the same namespace and checking the proxy once none is `Terminating`.